An operations lead at a property management company runs several Claude Tag agents. She wants a valid token from one agent to reach the maintenance system and a token from another to reach something else, and she needs a place to write down who counts as whom.

The anthropics/claude-tag-wif-gateway-sample gateway handles this by mapping a token's verified claims to a principal, meaning an identity in her own system, using a config file. `gateway/mapping.py` goes from claims to principal to allowed services. Three mappings are available:

1. Exact match on the token subject, which identifies one agent. This is the preferred option, and its entries go in `config.yaml` under `principals`.
2. An optional organization-wide mapping by subject prefix.
3. A mapping based on `slack_channel_id`, shown as an alternative.

Since her agents need different access, exact subject matches fit her case.